The Git workflow of the Claude Cookbooks repository starts with a feature branch named after the contributor and the feature. Commits should be atomic, meaning one logical change per commit, with clear, descriptive messages and references to issues when applicable. The contributor then pushes the branch and opens a pull request with `gh pr create` or through the GitHub web interface.

```bash
git checkout -b <your-name>/<feature-description>
# Example: git checkout -b alice/add-rag-example

git push -u origin your-branch-name
gh pr create  # Or use GitHub web interface
```